A Slack channel update in the Claude Tag API returns the channel itself. The returned object includes the settings that the channel stores and omits those it inherits from its workspace or the organization's Slack defaults. Code that reads the response therefore sees the channel's own values only. The Claude Tag API is in beta and limited to Claude Enterprise organizations.